Frontmatter hooks are Claude Code hooks defined directly in the YAML frontmatter of a skill or a subagent. They add to the other places hooks can live, which are settings files and plugins. The configuration format is the same one that settings-based hooks use: an event, a matcher, and a list of handlers. How long Claude Code keeps a frontmatter hook registered depends on whether it came from a skill or from a subagent.